**Will Claude act as me in Asana?**

*I'm the admin setting up Claude Tag's Asana connector. I assumed Claude would borrow the login of whoever is asking it, or mine since I'm configuring it. Is that how it works?*

No. Through the Claude Tag Asana connector, Claude reaches Asana using a credential of its own rather than one belonging to a person. That credential is a personal access token created from an Asana seat dedicated to Claude, which you paste into the connector's form. Neither your account nor the account of the teammate who mentions @Claude is what Claude uses to talk to Asana, so give the dedicated seat only the projects and teams Claude needs.